**Adding a line break in a Claude Code mod's text field**

A terminal user who wants a second line in a Claude Code mod's note field has two options, both matching the keys of the Claude Code prompt. One is a backslash followed by Enter. The other is Shift+Enter, which works only if the terminal emulator supports it. Enter alone does not break the line: it submits the field and runs `onSubmit`. This behavior belongs to the `Input` element when its `rows` prop is 2 or more, on Claude Code v2.1.301 or later.

```javascript
Input({ key: 'note', label: 'Note', rows: 4, placeholder: 'Write a note', onSubmit: () => {} })
```